**The safe-watermark cursor in webhook payloads**

The safe-watermark cursor is the `cursor` value carried in each webhook payload of the Model Context Protocol Events extension (SEP-3415, created 2026-10-05). A cursor is an opaque position in the event stream that a client stores in order to resume. Webhook delivery order is best-effort, because events are retried independently. The watermark makes the cursor safe to persist regardless of the order in which deliveries arrive.